Step 5 (Output) of Anthropic's `k12-lesson-plan-creation` skill is the stage where Claude makes the lesson documents, and it happens in one turn. Its timing depends on the teacher's path. If the teacher chose the full packet, Step 5 runs immediately. If the teacher asked for the quick draft, an in-chat preview of the lesson, Step 5 runs in the turn when the teacher approves that draft and gives the go-ahead.